**Why the test script and runner share a host**

Replies in a scripted test of a Claude Code self-hosted environment travel through the local filesystem: a Stop hook, which runs when Claude ends a turn, writes the final message to a file on the runner, and the test script picks it up there. For that handoff to work, CI has to launch the runner on the very machine that runs the script. The end-to-end test recipe is built on this co-location and on an existing environment and runner. Runners on other infrastructure fall under remote test runners instead. Self-hosted environments are a Team and Enterprise public beta.